# Worked Example: Sorting the Figures in The 2026 State of AI Agents Report

Suppose an analyst is preparing a planning memo on AI agents, meaning systems that reason, decide and act autonomously, and wants to cite Anthropic's 2026 State of AI Agents Report. The figures come from a late-2025 survey by Anthropic and the research firm Material, and they answer different questions, so the analyst sorts them first.

**Step 1: Impact already reported.** Outside engineering, the highest-impact use cases included data analysis and report generation at 60% and internal process automation at 48%.

**Step 2: Plans.** For 2026, 81% of organizations planned to take on more complex use cases, with 39% developing agents for multi-step processes and 29% deploying them for cross-functional projects. Separately, 56% planned to implement agents for research and reporting over the next year. The memo labels all four numbers as intentions.

**Step 3: Challenges.** The report listed integration challenges (46%), data quality requirements (42%) and change management needs (39%). The number 39% appears twice, once for multi-step development plans and once for change management, so the analyst names the measure each time.

**Step 4: Anthropic's interpretation.** Two statements are attributed to Anthropic rather than presented as statistics. One is that agents were in transition from task automation to strategic impact, from single-function pilots to cross-functional deployment, and from incremental efficiency to fundamental shifts in how work gets done. The other is that leaders in 2026 faced the question of how to scale agents strategically, not whether to adopt them.